**`search_result_location` citations in the Claude API**

`search_result_location` is the `type` of a citation that points to a search result, a retrieved document that the app sent Claude in a `search_result` block with citations enabled. The citation contains `source`, `title` and `cited_text`, which is the quoted text. It also has a few fields that locate the quote in the search results the app sent. In Python:

```python
{
    "type": "search_result_location",
    "source": "help.example.com/returns",
    "title": "How to return an item",
    "cited_text": "Start a return from the Orders page. Returns are free.",
    # ...plus a few fields that locate the quote in your search results
}
```